The aiohttp backend is the Anthropic Python SDK's alternative HTTP backend for high-concurrency async workloads on the Claude API. It is not the default: the async client uses httpx2 unless told otherwise. Using aiohttp requires installing the `anthropic[aiohttp]` extra, after which `DefaultAioHttpClient` is passed to the async client in place of the default backend.

```bash
pip install "anthropic[aiohttp]"
```